**When the returned code's causes all check out**

You've gone through every known cause of a linked billing `403` about a user profile, and none of them explains it. Turn to the causes of the neighboring code. In this beta feature of Claude Platform OAuth, a request with two faults, say a bad credential plus an unlinked customer, isn't guaranteed to get one particular code. That is the reason to handle both in one place. The codes in question are `user_profile_billing_not_authorized` and `user_profile_not_billable`.